Thirty seconds is the longest that Anthropic waits for an encrypt/decrypt roundtrip when it checks a customer's configured KMS key. If no result has arrived within that window, the check counts as timed out and the response status is `failure`. This roundtrip and its 30-second wait are triggered by the Validate External Key endpoint, `POST /v1/organizations/external_keys/{external_key_id}/validate`, in the Claude API's beta organization API.